**Code tab sessions where workflow agents fail at a usage limit**

If an agent in a dynamic workflow (a Claude-written script coordinating subagents) failed at a claude.ai usage limit in the Claude Code Desktop Code tab, check how the session was set up. Sessions over SSH or WSL, scheduled task sessions, and sessions launched from Remote Control or via a corporate launcher never get the pause that waits for a reset. One more condition blocks the pause even in a local session you started yourself: having `CLAUDE_CODE_DISABLE_NONESSENTIAL_TRAFFIC` set.